Priya, an IT director at a logistics company, has been told to bring Claude Enterprise to her staff. Her plan so far is a spreadsheet of open questions that grows every day, and she would like some structured training on the choices that a rollout involves.

Claude Academy has a course on this subject. Its full title is "Deploying Claude Enterprise with confidence: The five decisions that shape your rollout". As the title says, the course concerns a deployment of Claude Enterprise and is framed around five decisions. Its first lesson, "Five decisions and the frame", sits in the opening part called "The plan".

Priya can look for the course on Claude Academy under Courses, using that title. Between the planning part and the closing part, "Your rollout", she will find parts named Structure & Identity, Access, Governance, Spend and Visibility.